`iter.Next()`, `iter.Current()` and `iter.Err()` are the methods used on the iterator that `client.Messages.Batches.ListAutoPaging()` returns in the Anthropic Go SDK. `Next()` drives the `for` loop and fetches more pages as needed, `Current()` gives the message batch for the present step, and `Err()` is checked once the loop is over to catch a failure. This code prints the ID of every message batch:

```go
iter := client.Messages.Batches.ListAutoPaging(context.TODO(), anthropic.MessageBatchListParams{
	Limit: anthropic.Int(20),
})
for iter.Next() {
	fmt.Println(iter.Current().ID)
}
if err := iter.Err(); err != nil {
	panic(err.Error())
}
```